"Claude Code Best Practices: Power User Insights from Lightspeed Portfolio Companies" is a webinar from Anthropic that is available on demand. It is a technical session, and its subject is Anthropic's best practices for getting the most from Claude Code. Three featured speakers are listed: Thariq Shihpar, who works on Claude Code at Anthropic; Adam Mhatre, Co-founder & CTO at Photonium; and Matt Moore, Founder & CTO at Chainguard.